Look at the SPIRE registration entries before writing a federation rule for the Claude API, because the path portion of a SPIFFE ID follows whatever convention the operator set. VM and bare-metal workloads commonly use `spiffe://<trust-domain>/host/<hostname>/<service>`. The default from spire-controller-manager's `ClusterSPIFFEID` resource is `spiffe://<trust-domain>/ns/<namespace>/sa/<service-account>`. Whichever layout the entries follow should be reflected in the Anthropic federation rule's matcher for SPIFFE IDs, `subject_prefix`.